**One test is enough for employee, all tests are needed for contractor**

A single applicable test that supports employment is sufficient for an Employee (W-2) call, while an Independent Contractor (1099) call needs support from every applicable test. Both thresholds are measured against the legal purposes relevant to the engagement, for instance unemployment insurance or workers' compensation. Contractor status is therefore the harder label to reach for a proposed arrangement. This asymmetric standard is set by the worker-classification skill in the employment-legal plugin of Anthropic's claude-for-legal repository.